**Q: Sorting Claude API citations inside one text block, Python SDK. My documents are of mixed types. What key do I use?**

Sort on whichever start field the citation has. The citation format depends on the document type: plain text yields char locations, PDFs yield page locations, and custom content documents yield content block locations. The Claude Cookbook's Citations notebook handles all three by probing with `hasattr` and falling back to 0:

```python
def get_sort_key(citation):
    if hasattr(citation, "start_char_index"):
        return citation.start_char_index
    elif hasattr(citation, "start_page_number"):
        return citation.start_page_number
    elif hasattr(citation, "start_block_index"):
        return citation.start_block_index
    return 0  # fallback

sorted_citations = sorted(content.citations, key=get_sort_key)
```

Here `content` is a text block from `response.content`. Run the sort only after checking that the block's `citations` attribute exists and is non-empty.